An organization's compliance settings live at one path, /v1/organizations/compliance_settings, where GET reads them and POST changes them. Go code using the Anthropic SDK, anthropic-sdk-go, receives an `*anthropic.BetaComplianceSettings` from either request. The read is the beta method `client.Beta.Organization.ComplianceSettings.Get`, while the change is the beta method `client.Beta.Organization.ComplianceSettings.Update`.

```go
// client is the SDK client and ctx is a context.Context.
// query is an anthropic.BetaOrganizationComplianceSettingGetParams value.
current, err := client.Beta.Organization.ComplianceSettings.Get(ctx, query)

// params is an anthropic.BetaOrganizationComplianceSettingUpdateParams value.
updated, err := client.Beta.Organization.ComplianceSettings.Update(ctx, params)
```